# REST APIs and opaque clients: two ways to shape an OpenShell rule

NVIDIA's OpenShell Policy Advisor guide (v0.1.2) has an agent shape its proposed network rule according to whether OpenShell can inspect the traffic at L7, the application layer.

| | REST API | Opaque wire protocol |
|---|---|---|
| Case | The target is a REST API | The client can use the explicit proxy, but L7 inspection cannot read its protocol |
| Examples | `gh` calling `api.github.com` | `ssh`, `nc`, `git-remote-http` |
| `protocol` field | An L7 REST rule, `"protocol": "rest"` | Omitted, with default TLS handling retained |

REST rules are preferred where they fit because the prover, the gateway's automated checker, can state the change precisely: this method was added on that path. The guide calls L7 "the agent-speed path" for that reason. For opaque clients, it forbids proposing `protocol: tcp` or `tls: skip`. Those options bypass application-authority inspection, and an administrator must add such a rule explicitly.

Review depends on credentials. A proposal aimed at a host with no credential in scope can be approved automatically, provided the opt-in setting `proposal_approval_mode` has been set to `auto` (it defaults to `manual`) and the prover finds nothing new. Credentialed reach and capability changes are sent to a human reviewer by design.

The guide's standard for drafting is the narrowest rule: an exact host, an exact port, the exact binary when it is known, an exact method and the smallest safe path. Once the proposal is submitted, the agent keeps the `accepted_chunk_ids` from the response, explains to the developer what it asked for, and calls `GET /v1/proposals/{chunk_id}/wait?timeout=300` for every accepted ID.